# Vendor Evaluation: What to Ask a SPIFFE Product Before Relying on It for Claude API Access

Several commercial products issue identities that conform to SPIFFE, the CNCF workload identity standard whose open-source reference implementation is SPIRE. Anthropic's Workload Identity Federation works with such a product when it emits OIDC-compatible JWT-SVIDs, meaning SPIFFE identities issued as signed JSON Web Tokens. Four questions test whether a candidate qualifies in practice.

**1. Can the product put `iss` and `iat` in its JWT-SVIDs?** Conformance to the spec does not settle this. The JWT-SVID spec mandates neither claim, while Anthropic requires both on top of `sub` and `aud`. Ask how each one is configured.

**2. Does it offer an OIDC discovery endpoint for the trust domain?** For `discovery` mode, Anthropic has to read the discovery document at a publicly reachable HTTPS URL, and that URL must satisfy Anthropic's constraints on URL fields. The product needs an equivalent of SPIRE's OIDC Discovery Provider. Without one, the trust domain's JSON Web Key Set has to be exported for `inline` registration.

**3. How do workloads fetch a token?** The SPIFFE Workload API makes the caller supply `aud` when fetching, so a workload calling `FetchJWTSVID` passes `https://api.anthropic.com`. Deployments that use spiffe-helper set the same value in `jwt_audience`.

**4. Is the setup documented?** The SPIRE configuration steps do not carry over to another issuer. Its discovery endpoint and JWT-SVID retrieval are configured from the vendor's own documentation.

Once `iss` and `iat` are populated, the remaining stages are shared across implementations: configuring Anthropic, acquiring and using the token, and scoping the federation rule.